Over lunch, a rheumatologist hears heart specialists describe software that flags patients whose care could be improved. He asks whether his own specialty is on anyone's roadmap, and when.

According to Anthropic's case study, it is planned. Qualified Health and the University of Texas System intend to expand their Claude-powered patient screening from cardiology to primary care, vascular, GI, rheumatology and neurology by the end of 2026. This is a plan, and the deployment that the case study describes in detail is in cardiology, at the University of Texas Medical Branch's Sealy Heart and Vascular Institute. Dr. Peter McCaffrey, UTMB's Chief Digital and AI Officer, gave the reasoning: "We started in cardiology, but this isn't just a cardiology tool." He said the same problem exists everywhere, citing a GI patient with early cirrhosis and a vascular patient with an aneurysm never flagged.